**Best practices in the listener-creator skill**

The listener-creator skill, found in the email-agent demo of Anthropic's claude-agent-sdk-demos repository, lists best practices for the email listeners that Claude writes. "Filter Early" means returning as soon as an email fails basic criteria such as sender. "Clear IDs" asks for listener IDs that are descriptive and unique. "Error Handling" says to wrap context method calls in try-catch when appropriate; these are `ListenerContext` methods such as `context.notify` and `context.archiveEmail`. "Notify Wisely" limits notifications to things that are truly important.